A junior analyst can explain exactly what should happen after a certain alert fires, but he has never written an automation file. He wonders whether a plain description could be enough to get something running.

According to its Claude marketplace listing, the CrowdStrike Falcon Fusion plugin builds Falcon Fusion workflows from a natural language prompt. He describes what he wants to automate, and the listing says Claude then carries out six steps. It discovers real action IDs from the live API, since workflow actions are referenced by ID. It authors the workflow as YAML with the correct schema and CEL expressions. It validates that YAML against the Charlotte JSON schema. It imports the workflow to his CID, the destination for his workflows, and releases it. Finally, it triggers execution.